How many permissions should an integration with Claude's Compliance API hold? As few as its work requires, and at least one. The choices map to four jobs: reading activity events (`read:compliance_activities`), reading chats, files, and users (`read:compliance_user_data`), deleting chats, files, projects, and code artifacts (`delete:compliance_user_data`), and reading organization metadata and effective settings (`read:compliance_org_data`). These permissions are the scopes of a Compliance Access Key, and a Claude Enterprise organization picks them when the key is created.